**Worked example: a platform team reviews its plugins and tools for Claude Code 2.1.331**

A platform team publishes a Claude Code plugin and distributes two plugin marketplaces, which are catalogs that plugins are installed from, through the managed setting `extraKnownMarketplaces`. Its developers work in terminal sessions on Amazon Bedrock.

**A companion plugin.** The team's main plugin pairs well with a second one that some developers will not want. Claude Code 2.1.331 added `optionalDependencies` to plugin manifests for this case. A plugin listed there installs along with the plugin that lists it, and a developer can later disable or uninstall it on its own. When auto-update newly installs a plugin as a dependency, the auto-update notice now names it separately from the plugins that were updated.

**Marketplace updates.** The 2.1.331 changelog gives notice that a future release, on or after November 30, 2026, will make marketplaces in managed `extraKnownMarketplaces` auto-update by default. The team is content for one marketplace to follow the new default and leaves its entry alone. It wants the other excluded, so it adds one line to that marketplace's entry:

```json
"autoUpdate": false
```

**Code Mode.** Because 2.1.331 added Code Mode support in terminal sessions on Amazon Bedrock, the developers' setup is now covered. Terminal sessions on Google Cloud's Agent Platform, Microsoft Foundry and Claude Platform on AWS gained the same support. The team also maintains MCP (Model Context Protocol) tools, and Code Mode tool search now shows more of each tool's description, with its limits, formats and defaults.